Payroll at a bakery chain emits an event when someone's contract ends, and it carries the person's email address. A developer wants that event to free the leaver's Claude seat without anyone opening a settings page.

In a Claude Enterprise organization, two Admin API calls do it. First find the member, which needs `read:members` (Python shown):

```python
client = anthropic.Anthropic()

users = client.organization.users.list(email="departing@example.com")

for user in users:
    print(f"{user.id}: {user.email} ({user.role})")
```

Then send `DELETE /v1/organizations/users/{user_id}` with that `id`, which needs `write:members`. The seat, if the person had one, returns to the pool.

The handler needs a second branch. Someone who was invited but never joined produces an empty lookup, so list the invites and withdraw their `pending` invite instead. Members who hold administrative roles cannot be removed through the API.